**Timeline: the life of a Zoom Meeting SDK session on macOS**

The Zoom plugin for Claude, a partner-built plugin in the anthropics/knowledge-work-plugins repository, includes a preflight runbook for the Meeting SDK on macOS. It asks developers to confirm that their app moves through four lifecycle stages in order, and it adds checks for what happens during the meeting and at teardown.

**Stage 1, setup.** The app initializes the SDK and registers its event handlers.

**Stage 2, authentication.** The SDK session or token is authenticated.

**Stage 3, entry.** The app joins or starts the meeting or webinar, using credentials that suit the user's role.

**Stage 4, in the meeting.** The app handles in-meeting events along with network and media state updates. The runbook has three rules for event and state handling. Changes in meeting or session state should be correlated with the participant's identity and role. Reconnect and waiting-room transitions should be handled explicitly. Callback, promise and event handlers should be idempotent, meaning that a repeated run has no additional effect, so that duplicate actions are avoided.

**Afterwards, cleanup.** The app leaves the meeting and releases SDK resources cleanly. Listeners and subscriptions are removed when the component or the app is torn down.

**Between releases.** The runbook's upgrade advice is to re-check the quarterly version enforcement windows before release updates.